A team on Claude Platform on AWS that wants records of Anthropic staff viewing its content should look in the Compliance API; AWS CloudTrail is not where those events are produced. A team on Claude Models on Google Cloud (Anthropic managed) also finds them in the Compliance API, authenticating with Google Cloud credentials to read them. Both platforms are covered surfaces for the feature that produces these records, Access Transparency.